A developer maintaining a library catalogue server sees two odd calls in the logs. One client misspelled a method name. Another called a real method that belongs to a feature her server never announced. She assumes the two cases need two separate error codes.

Under the Model Context Protocol (MCP) specification version 2026-07-28, one error covers both. `MethodNotFoundError`, JSON-RPC code -32601, means that the requested method does not exist or is not available. An MCP server sends it whenever a client invokes a method the server does not implement. That includes a method that is genuinely unknown, like the misspelled one, and a method gated behind a server capability (a feature the server advertises to clients) that this server did not advertise. Her handler can therefore return -32601 for both log entries, with a short `message` explaining which method failed.